**Q: Is the table of remote MCP servers in the Claude Platform documentation the full catalog of MCP servers, or is there a bigger list somewhere?**

That table holds examples only. Hundreds more MCP servers can be found on GitHub at https://github.com/modelcontextprotocol/servers. Remote MCP servers give remote access to services and tools through the MCP protocol, and Claude API developers connect to them with the Anthropic MCP connector API. If you find a remote server you want to use, read its documentation, obtain the necessary authentication credentials and follow its provider's connection instructions. Connect Claude only to remote MCP servers you trust, after reviewing each one's security practices and terms.